A visual design follow-up prompt asks Claude to add design elements beyond the basics once it has created LaTeX course materials. Margin notes, visual hierarchies and call-out boxes are typical additions, meant to make the content more functional and engaging. An example prompt: "Add margin notes with key insights, a visual table of contents at the chapter start, and use different shading for 'Quick Check' boxes where students can test understanding before moving forward."